**PostToolUse**

PostToolUse is the Claude Code hook event that fires after a successful tool call. Hooks are deterministic code run at fixed points in the agentic loop, and this event is the usual place for auto-formatting or an auto-lint. Its timing carries a limit: the tool has already run by the time PostToolUse fires, so blocking there is too late to stop the call. The hook can still feed text back to Claude.